**Our users keep typing while tools run. With async tools in the Claude Messages API, can I tack their new text onto the message that carries my tool results?**

Not while certain work is unfinished. As long as a server tool call, an MCP connector call, or a run of Claude's code (from programmatic tool calling) is unfinished, the `user` message can contain only `tool_result` blocks.

Store what the user typed and keep it until a response leaves none of those unfinished, then send it. To spot an unfinished server tool or MCP call, look for a `server_tool_use` or `mcp_tool_use` block whose `id` doesn't appear as `tool_use_id` in any later block of the response.